A release-testing tool needs its agent to download public source code, grab release binaries and contact container registries, while the rest of the internet stays closed. The developer is unsure which addresses to type in.

In a Claude Managed Agents (beta) cloud environment with `limited` networking, setting `allow_package_managers` to `true` in the `networking` config opens these hosts to the agent's sandbox, beyond those in `allowed_hosts`:

- Code hosting: `github.com`, `api.github.com`, `codeload.github.com`, `raw.githubusercontent.com`, `objects.githubusercontent.com`, `release-assets.githubusercontent.com`, `gitlab.com` and `bitbucket.org`.
- Containers: `registry-1.docker.io`, `auth.docker.io`, `production.cloudflare.docker.com`, `download.docker.com` and `ghcr.io`.

Despite its name, the setting therefore covers code and container hosts as well as language package registries. It defaults to `false`. A code host outside the list, such as the company's own Git server, goes in `allowed_hosts` as a bare hostname. Anthropic maintains the list and can change it.